Anthropic-managed execution delivers programmatic tool calling, where Claude calls your tools from a script, as sandboxed execution in managed form. The environment is an opinionated Python setup tuned for Claude. Anthropic takes care of container management, code execution and secure tool call communication. The feature is built on the code execution infrastructure and uses the same sandbox containers, so container data, including execution artifacts and outputs, is retained for up to 30 days. It needs code execution tool version `code_execution_20260120` or later.